Registering, re-registering or deregistering a trade in Germany involves a filing that Claude can fill out and send for signature on behalf of a GmbH or UG. Three tools match the three filings, `create_gewerbeanmeldung`, `create_gewerbeummeldung` and `create_gewerbeabmeldung`, and a fourth is named `create_gewerbeanmeldung_unterzeichnung_link` (Unterzeichnung means signing). They are part of the Legistry connector in the Claude marketplace.